**Q: What jobs is Meridian Connector for Xero meant for?**

Its listing in the Claude plugin marketplace names four example uses: month-end close, books review, new client onboarding and weekly accounts payable. These are offered as examples and not as a closed set, because the listing also says that a firm can "build checklists for the other deliverables your firm produces." In each case the accounting team delegates the work to Meridian Starter from Claude or Cowork, and the work is carried out across the Xero clients that the firm has authorized, using reusable checklists and client-specific context.